Four labels are enough for most comparisons of competitors' features. A product that lacks a capability is marked Absent, and one whose version is limited by significant gaps or poor execution is marked Weak. A capability that works and does the job without standing out earns Adequate, while a market-leading, deeply functional and well-executed one earns Strong. Anthropic's product-management plugin calls this the simple scale in its competitive-brief skill and recommends it for most cases.